# Troubleshooting: MCP resource notifications never arrive

This entry applies to Model Context Protocol (MCP) clients and servers on specification version 2026-07-28. Resource notifications travel on a stream that the client opens with a `subscriptions/listen` request, and there are two kinds that are requested differently.

**Symptom: the server added a resource, but the client heard nothing.**
The relevant message is `notifications/resources/list_changed`. Check first that the server declared `listChanged` in its `resources` capability, since the expectation to notify applies to servers that did. Check next that the client opened its `subscriptions/listen` stream with `resourcesListChanged: true`, because those clients are the recipients. Sending it is a SHOULD-level requirement. The message looks like this:

```json
{
  "jsonrpc": "2.0",
  "method": "notifications/resources/list_changed",
  "params": {
    "_meta": { "io.modelcontextprotocol/subscriptionId": "listen-1" }
  }
}
```

**Symptom: a file changed, but no update came.**
Changes to an individual resource are reported by `notifications/resources/updated`. The client has to name that resource's URI in `notifications.resourceSubscriptions` of its `subscriptions/listen` request. After that, the server delivers the notification on the resulting stream each time a watched resource changes. Confirm too that the server advertises the optional `subscribe` feature, which is independent of `listChanged`.

**Symptom: a notification arrived, but the client cannot tell what it concerns.**
Look in `params._meta` for `io.modelcontextprotocol/subscriptionId`, which both notification types carry. The updated notification adds the `uri` of the changed resource:

```json
{
  "jsonrpc": "2.0",
  "method": "notifications/resources/updated",
  "params": {
    "_meta": { "io.modelcontextprotocol/subscriptionId": 4 },
    "uri": "file:///project/src/main.rs"
  }
}
```